Reviewing a pull request for an event-ticketing chatbot, an engineer sees a teammate raise the retry deadline in the credential-renewal code to 20 seconds "for resilience." The code is Anthropic's full Python refresh sample for Linked billing, in the Claude Platform OAuth beta, and its numbers depend on each other:

```python
import httpx2  # comes with the Anthropic SDK

REQUEST_TIMEOUT = httpx2.Timeout(10, connect=2)
SECOND_REQUEST_DEADLINE_SECONDS = 4  # keep this under the 10-second read timeout
```

The sample allows 2 seconds to reach `auth.claude.com` and 10 seconds for an answer. A second request goes out only within 4 seconds of the first. That leaves it time to arrive inside the 30 seconds in which a replaced refresh token can be repeated. It also keeps the resend inside the 10-second wait, so a request that timed out is never sent again.

When only the write to the secret store fails, the sample retries the write and doesn't refresh again.